`chan_` at the start of a project ID marks a project in the new projects experience. When such an ID shows up in a Usage and Cost Analytics API report grouped by project (beta, Claude Enterprise only), its name comes from Get Project Usage, an endpoint of the Claude Enterprise Analytics API. Call it with the Analytics API key you used for the report. Get Project Usage can leave a project without a name. A project that was upgraded to the new projects experience can also be listed under two IDs, which can give it two rows.